Legal review at an agricultural cooperative is backed up, and a new agreement from Anthropic sits in the queue. A developer who maintains an employees-only crop-report summarizer wonders whether he has to wait for that signature before he can try newer models under his organization's existing retention arrangement.

It depends on what the approved company wants. On Claude Platform, the Enterprise Frontier Safeguards (EFS) terms must be accepted to use EFS, which is in beta, or Enterprise Data Controls. They aren't needed for the data retention exemption, which lets an organization that already has Legacy zero data retention (Legacy ZDR) use supported Covered Models, the models that require data retention, under Legacy ZDR. Eligible organizations marked **Internal use** get the exemption whether or not the terms are accepted. The exemption doesn't turn Legacy ZDR on, and it excludes organizations with HIPAA readiness turned on.